Which settings can differ from one person to the next? A cloud architect at an insurer asks this while planning a Claude Office add-in rollout across teams on Google Cloud, Bedrock and an LLM gateway.

On Anthropic's Entra app, exactly eight keys work as per-user extension attributes, the user fields written by the `update-user-attrs` command of the `claude-for-msft-365-install` plugin. `gateway_token` holds a per-user API key, useful for rotation. `gateway_url` routes different teams to different gateways. `gcp_project_id` puts teams on different GCP projects, and `gcp_region` is a data-residency override. `google_client_id` and `google_client_secret` give a team its own OAuth client, which is uncommon. `aws_role_arn` and `aws_region` cover different Bedrock roles by team.

The add-in reads these as `extn.*` claims in the ID token, which requires `entra_sso=1` in the manifest. Anthropic's app issues such claims for no other attribute, so a value under any other name never reaches the add-in.